**Checklist mindset for retrying a declined Claude request by hand**

*Since the retry is just a continuation of a refused call, does the Claude API go easier on validation the second time?*

No, there is no leniency. When your own code resends a refused request to a different model, that fallback model validates it exactly as it would a brand-new request. A setting that was legal on the first model can be illegal on the second, so go through every field whose rules depend on the model before you send.

Forced tool use is a good illustration. Claude Haiku 5.5 accepts it, but Claude Sonnet 5.5 rejects it. A body that passed validation on Haiku 5.5 with a forced tool will therefore be turned away by Sonnet 5.5.